A hobbyist building an open-source garden planner sends raw HTTP requests to Claude on Azure and wonders which header carries the secret, which currently sits in a file about to be pushed to a public repository.

With API key authentication on Claude in Microsoft Foundry, either of two headers works: `api-key` or `x-api-key`. A developer using an Anthropic SDK can give the key to the SDK instead of setting a header. The key is the **Key** value on the deployment's **Details** tab in the new Foundry portal.

That file should not be pushed. Anyone who has the key can make requests to Claude through the hobbyist's Foundry resource, so it must never be committed to version control or shared publicly. The SDK's Foundry client reads `ANTHROPIC_FOUNDRY_API_KEY` automatically when it is defined, which lets the key stay out of the code.